**Background reading on why the annotations group exists**

*I just stumbled on the MCP Tool Annotations Interest Group and I'm curious what prompted it. Is there something I could read to understand the reasoning before I join a discussion?*

Read the MCP blog post "Tool Annotations as Risk Vocabulary", which frames the motivation for the group's work. It's at https://blog.modelcontextprotocol.io/posts/2026-03-16-tool-annotations/.

The group's charter adds a short rationale of its own. Six independent SEPs propose annotation changes to the Model Context Protocol, each solving real problems, but they lack the coherent, cross-cutting perspective that a dedicated group can bring. The Interest Group therefore gathers use cases from server and client authors, evaluates existing and proposed tool annotations such as `readOnlyHint` and `destructiveHint`, and considers the long-term future of the annotation model.